# Worked Example: Investigating an Open PagerDuty Incident

An engineer wants to understand the newest high-urgency incident. Every call below is documented in the endpoint reference of the `pagerduty-api` skill in Anthropic's `claude-tag-plugins` repository.

**Find it.** The list endpoint filters on status and urgency and sorts newest first.

```
GET /incidents?statuses[]=triggered&urgencies[]=high&sort_by=created_at:desc
```

The search could be narrowed with `service_ids[]`, `team_ids[]`, `user_ids[]` (currently assigned users), `incident_key`, or an ISO-8601 `since`/`until` window, and `date_range=all` is accepted too. Sending the same filters to `GET /incidents/count` yields the number of matching incidents.

**See what fired.** Alerts are the raw trigger events that PagerDuty groups under an incident.

```
GET /incidents/{id}/alerts?statuses[]=triggered
```

For alerts, `statuses[]` takes `triggered` or `resolved`, and `alert_key` and `sort_by` are available. The payload from the originating monitoring system sits in each alert's `body.details` / `body.cef_details`. If an alert belongs elsewhere, `PUT /incidents/{id}/alerts/{alert_id}` re-associates it with a different incident, and the same PUT can resolve it.

**Read the timeline.** The incident's own log shows paging, acknowledgement and resolution.

```
GET /incidents/{id}/log_entries
```

For activity beyond this incident, `GET /log_entries` covers the whole account and accepts `since`/`until`, `team_ids[]` and `include[]`. Setting `is_overview` to true keeps only high-level trigger, escalate and resolve entries.

**Look for context.** Two further calls widen the picture.

```
GET /incidents/{id}/related_incidents
GET /incidents/{id}/past_incidents
```

The first returns related incidents grouped by machine learning, and the second returns similar incidents from the past.